Armanino's document request tool uses Claude to generate formal notes automatically when a client submits an incorrect document during an audit. Each note explains why the document is wrong and gives the client detailed guidance. AJ Yawn, Partner in Charge for Product and Innovation at the accounting firm, set the standard this way: "We needed this Claude-powered experience to act like a seasoned auditor."